**What reference files come with the build-mcp-app skill?**

The `build-mcp-app` skill, part of the `mcp-server-dev` plugin in the anthropics/claude-plugins-official repository, ships six files in its `references/` folder. They are `iframe-sandbox.md`, `widget-templates.md`, `apps-sdk-messages.md`, `payload-budgeting.md`, `abuse-protection.md` and `directory-checklist.md`. The skill itself helps you build an MCP app, meaning an MCP server that also serves interactive widgets rendered inline in chat. The reference files hold material that doesn't fit in the main instructions: sandbox rules, HTML scaffolds, the `App` messaging API, tool-result size limits, abuse protection, and preparation for connector-directory submission, in that order.